Unsafe categories can be customized for each application, whether the list includes "Conspiracy Theories", "Self-Harm" or an added entry such as "Underage Posting". Claude must read an application's moderation requirements correctly, and a developer therefore begins with a prompt that states them. In Anthropic's Python example for the Claude API, that prompt asks Claude whether a given message warrants moderation under the categories the developer defined, and it lives in the function `moderate_message`.

```python
def moderate_message(message, unsafe_categories):
```